**The "phone a friend" prompt for Claude**

The "phone a friend" check is an example prompt in Claude Academy's discernment toolkit for finding reviewers in your own network. It has Claude proceed one step at a time and wait for each answer. Claude checks whether email is connected, asks for the piece of work, names the expertise needed to judge it, searches email for people who have it, and suggests 2–4 of them. Each suggestion carries a one-line reason and a short message to send. The prompt forbids guessing at names, contacting anyone, and quoting your emails in the suggested notes.